**One jq filter: which person stands behind a remote session?**

Claude Enterprise organizations list cloud sessions with the Compliance API endpoint `GET /v1/compliance/apps/sessions/remote`. Given a saved response in `sessions.json`, this filter prints each session's owner and the human linked to it.

```bash
jq -r '.data[] | [
  .id,
  (.user.id // .agent_id),
  (.user.id // (.started_by_user | if . == null then "unknown" else tojson end))
] | @tsv' sessions.json
```

The second column relies on a firm rule: a session belongs to a user or to an agent, never both. A user-owned session has a `user` object with `id` and `email_address`, and its `agent_id` is `null`. An agent-owned session has `user` set to `null` and an `agent_id` that starts with `cagt_`. The filter reads `id` because `email_address` turns `null` once the owner is no longer a member of any organization the key can read.

The third column falls back to `started_by_user`, which names the human who started an agent-owned session when one is recorded. It can be `null` on a Claude Tag session, hence the `unknown` branch. User-owned sessions always leave it `null`.

Cloud runs of a Cowork scheduled task need no special case. Their sessions have the same owner as the task, so a task that a user created in Cowork yields sessions with that person in `user` and with `agent_id` and `started_by_user` both `null`.

How the file was fetched matters. A `user_ids[]` filter (1–10 IDs from List organization users) matches the owning user only. It would find those scheduled task sessions but drop every agent-owned one, including Claude Tag sessions started by a Slack mention. Omit the filter to exercise the agent branch.